Each morning an on-call engineer at an online retailer opens the same dashboards, takes a look, and posts "all fine" in Slack. When an alert fires, someone has to drop their task and start digging.

Claude Tag, which puts Claude in Slack channels on Team and Enterprise plans, covers both chores under watching monitors and alerts. It can run scheduled dashboard checks, and it can investigate alerts as they arrive.

This use needs a monitoring connection such as Datadog, Sentry, or PagerDuty. A connection is an external service an admin has connected for the channel, and Claude Tag begins with no access of its own to outside systems. The engineer should first ask `@Claude what can you access from this channel?` and, if monitoring is missing, ask an Owner or a Claude Tag admin to connect it.